**Q: New to Claude Code hooks. Can my end-of-session script tell whether someone ran /clear or logged out?**

Yes. A `SessionEnd` hook, which runs when a Claude Code session ends, gets a `reason` field alongside the common input fields. The values are:

- `clear`: the session was cleared with `/clear`
- `resume`: the user switched sessions through interactive `/resume`
- `logout`: the user logged out
- `prompt_input_exit`: the user exited with the prompt input showing
- `other`: any other exit reason

Your script can read `reason` from its input, or a matcher can filter on it so the hook runs only for the exits you care about. A sample input:

```json
{
  "session_id": "abc123",
  "transcript_path": "/Users/.../.claude/projects/.../00893aaf-19fa-41d2-8238-13269b9b3ca0.jsonl",
  "cwd": "/Users/...",
  "hook_event_name": "SessionEnd",
  "reason": "other"
}
```